To change the Anthropic Computer Use Demo's code from the host while the demo runs in Docker, the container has to see the host's copy of the Python module. The development workflow in the `computer-use-demo` project of anthropics/claude-quickstarts handles this with a volume mount: the host folder `$(pwd)/computer_use_demo` is mapped to the container path `/home/computeruse/computer_use_demo/`. The mapping is passed to `docker run` as a `-v` option:

```bash
-v $(pwd)/computer_use_demo:/home/computeruse/computer_use_demo/
```